Suppose a direct integration with the Claude Messages API dispatches on the `type` of each streamed event and one day receives a value that has no matching case. That situation is expected, and the integration should cope with it gracefully and not treat it as a broken stream. The reason lies in the Claude API versioning policy, under which additional streaming event types may be introduced.